At a company building a real-estate listing generator on Claude Platform, the cloud engineer messages the Organization Admin: "The KMS key exists, here's the ARN." The admin now has to tell Claude about it.

This is the add step for a customer-managed encryption key (CMEK), a key you create in your own AWS account and let Anthropic use. In the Claude Console, on the Data retention page:

1. Under **Encryption keys**, click **Add key**.
2. Enter a **Display name** and select **AWS KMS**.
3. Click **Continue**.
4. Compare the key policy with the **Organization ID for the key policy** in the dialog box.
5. Paste the ARN into **KMS key ARN** and click **Add**.

Two steps follow on Claude Platform: verifying the key from the **Encryption keys** list and attaching it to a workspace.